# Design note: sending photos to Claude through the beta Messages API

**Goal.** An app lets people ask a question about a photo. Each question is a single query, which `POST /v1/messages` supports alongside stateless multi-turn conversations. The endpoint takes input messages with text and/or image content, and the model generates the next message.

**Message format.** `content` may be a string or an array of typed content blocks. A string stands for exactly one `"text"` block, so `"content": "Hello, Claude"` and `"content": [{"type": "text", "text": "Hello, Claude"}]` mean the same thing. A photo needs its own block, so the app uses the array form:

```json
{
  "role": "user",
  "content": [
    {"type": "image", "source": {"type": "url", "url": "https://example.com/plant.jpg"}},
    {"type": "text", "text": "What plant is this?"}
  ]
}
```

**Image source.** A block with `type: "image"` takes one of three sources. The app uses the URL source shown above for hosted photos. A file source, `type: "file"` with `file_id`, covers photos known by file ID, and a base64 source is the third option.

**Transformations.** The image block has an optional `transformations` field that configures what the server does to the image before the model observes it. Each key names a condition for which the server transforms images, and the value picks the transformation to apply. Any key left out keeps its default behavior. The app wants the defaults, so it omits the field; sending `"transformations": {}` would have the same effect.